The quantitative research seat belongs to the front office in the operating model of Anthropic's guide "The AI investment firm". For this function, the guide lists data exploration, signal code and backtests as the work that Claude takes on. It lists a single item as staying with the team: "Coming up with new ideas to test".